A technical writer built a mod, a plugin that runs code inside Claude Code, that adds house style notes to the opening context and reacts when Claude stops. On her work laptop, those hooks never fire.

Her employer's machine has managed settings, so Claude Code's built-in guard, `sec-default@builtin`, loads. It also loads with a `managed-mcp.json` file or a Team or Enterprise `/login` session. With the guard loaded, a user's mod's hooks on these events don't run by default:

- `classic.<Event>`, such as `classic.Stop`: settings hook events
- `prompt.compose`: the system prompt's list of sections
- `prompt.section`: one section of the system prompt
- `prompt.context`: context sent with a conversation's first message
- `prompt.attachment`: a message Claude Code adds for Claude, such as a reminder

An administrator can install the mod so that it counts as the organization's own, and these hooks then run.